A scientist reviewing a colleague's cluster plot of chromatin accessibility asks how long the model trained and what representation the clusters were built on. The colleague ran `analyze_scatac`, from the PeakVI reference in the scvi-tools skill of Anthropic's bio-research plugin. Once filtering, binarizing and peak selection are done, the function runs these lines:

```python
scvi.model.PEAKVI.setup_anndata(adata, batch_key=batch_key)

model = scvi.model.PEAKVI(adata, n_latent=n_latent)
model.train(max_epochs=200, early_stopping=True)

adata.obsm["X_PeakVI"] = model.get_latent_representation()

sc.pp.neighbors(adata, use_rep="X_PeakVI")
sc.tl.umap(adata)
sc.tl.leiden(adata, resolution=resolution)
```

Training is capped at 200 epochs with early stopping turned on. PeakVI, a deep generative model for scATAC-seq data, produces a latent representation that is stored in `adata.obsm["X_PeakVI"]`. The neighbor graph is computed on that representation, and UMAP and Leiden clustering follow. Unless the colleague changed them, `n_latent` was 20 and `resolution` was 0.5.